Ravi is building a research assistant in which a main agent hands work to helper agents and shows progress in an interactive panel over the Model Context Protocol (MCP). He wants to propose rules for how the helpers coordinate and how long-running jobs are tracked, and he plans to send everything to the MCP Apps Working Group.

Only part of it fits there. That group maintains MCP Apps, the official extension for interactive user interfaces over MCP, and general agent orchestration is out of its scope. Agent loops and sub-agent coordination go to the Agents IG. Task management goes to the Tasks and Events WG. The MCP Apps Working Group covers just the interactive UI surface and its integration points. Ravi should split his proposal three ways and keep only the panel and its integration for the MCP Apps group.